**One of my design systems shouldn't go out to the whole org when we move to Claude. How do I hold back just that one?**

Turn off "Published" for that design system in standalone Claude Design (claude.ai/design) before it moves. It then arrives in Claude shared only with its owner and the people added to it by name, instead of being shared with everyone, as most published, non-private design systems are when Organization-wide sharing is on. Timing matters, because turning off "Published" once the move is done changes nothing in Claude. Don't unpublish your organization's default design system; that one should stay published.